A user who has linked BioRender in Claude and wants to confirm that Claude Code picked it up should look in the claude.ai section of the list that this command displays:

```
/mcp
```

When BioRender is missing from that section, the next move is to select Show unused connectors, found at the section's end. This check for the BioRender connector assumes Claude Code was signed in to the same Claude account and restarted.